**Worked example: one developer's daily session total from the Claude Code Analytics API**

A manager wants to know how many Claude Code sessions one developer started on September 8, 2025. The Claude Code Analytics API reports daily metrics per actor, meaning a user or an API key, so the work starts by requesting that day with cURL:

```bash
curl "https://api.anthropic.com/v1/organizations/usage_report/claude_code?\
starting_at=2025-09-08&\
limit=20" \
  -H "anthropic-version: 2026-10-21" \
  -H "x-api-key: $ANTHROPIC_ADMIN_KEY"
```

Results are paginated with opaque cursors, which are tokens to pass back unchanged. To continue, repeat `starting_at` and place the previous response's `next_page` value in the `page` parameter:

```bash
curl "https://api.anthropic.com/v1/organizations/usage_report/claude_code?\
starting_at=2025-09-08&\
page=page_MjAyNS0wNS0xNFQwMDowMDowMFo=" \
  -H "anthropic-version: 2026-10-21" \
  -H "x-api-key: $ANTHROPIC_ADMIN_KEY"
```

Once all pages are collected, suppose the developer appears in two records. One has `terminal_type` set to `vscode` and `num_sessions` of 3, and the other has `terminal_type` set to `tmux` and `num_sessions` of 2. These are not duplicates. An actor can have several records for a day, one for each combination of `terminal_type`, `customer_type`, `subscription_type` and `is_remote` values. Adding the records gives the daily total, which is 3 + 2 = 5 sessions.

The same addition applies to the other productivity counts that the API tracks: lines of code added and removed, commits, and pull requests created using Claude Code. The API also reports acceptance and rejection for the Edit, MultiEdit, Write and NotebookEdit tools.